Anthropic's Message Batches API trades immediacy for a lower price on the Claude API. It accepts ordinary Messages API requests, groups them into a batch and processes them asynchronously, so answers are collected later instead of arriving in the reply to the submission. Every token used in a batch is billed at 50% of the standard price. Most batches complete within 1 hour, although the maximum is 24 hours. That timing makes the Message Batches API a fit for work that nobody needs answered right away.